Claude API responses delivered as server-sent events (SSE) or as JSONL are generally what the Anthropic C# SDK's streaming methods correspond to, and those methods hand the response over as a stream of chunks. A naming convention marks them, and it applies whether or not a non-streaming counterpart exists: the method name always ends in `Streaming`.